**Entra ID admin here. What exact redirect URI does the Claude Code terminal need for our gateway sign-in, and where does it go?**

Open the application that you registered for the same sign-in in Claude Desktop. Under **Mobile and desktop applications**, add:

```
http://127.0.0.1/gateway-sign-in/callback
```

Should the portal refuse the address, put it in the app manifest as a redirect URI for a public client (mobile and desktop). Leave the Claude Desktop URI in place alongside it. This registration applies when developers sign in through Entra ID to a gateway or an Amazon Bedrock proxy, or with in-app Workforce Identity sign-in. If your **Redirect host** is `localhost`, write `localhost` in place of `127.0.0.1`.